A freelance developer turned telemetry off in Claude Code long ago. He has heard that some capabilities reach sessions gradually, and he wonders whether his setup, which connects directly to the Anthropic API, will miss having unattended actions checked on Anthropic's side.

That check is server-side classifier review. In auto mode, Claude Code can ask the server to review actions as part of the session's model requests rather than send classifier requests itself.

With telemetry off, his session doesn't fetch feature flags, and Claude Code has a specific rule for that case. From v2.1.282, a session on a direct connection to the Anthropic API that doesn't fetch feature flags asks the server by default, in any kind of session. He needs Claude Code v2.1.282 or later for this default to apply.